An infrastructure administrator, Hana, looks after an external key that her organization uses with Claude Platform. Last month it stopped working over a weekend, and nobody noticed until Monday. She wants an alert that raises itself and clears itself.

The Claude API's beta webhooks provide a pair of events for this. `external_key.failed` is for an external key that stopped working, and `external_key.recovered` is for one that works again. Both carry `external_key_id`, an ID of the form `ekey_...`, together with `organization_id` and `id`. In Python, with the payload parsed into a dict and her own alert functions:

```python
data = event["data"]
if data["type"] == "external_key.failed":
    open_alert(data["external_key_id"])
elif data["type"] == "external_key.recovered":
    close_alert(data["external_key_id"])
```

Her alerts are keyed on `external_key_id` because `data.id` is deprecated. Neither event includes a `workspace_id`.